Building a system in which Claude hands parts of a job to subagents raises prompting questions that three Anthropic guides answer per model. A developer on Claude Opus 4.8 or Claude Opus 5 should open that model's guide and find subagent control. A developer on Claude Fable 5.2 or Claude Mythos 5.2 uses the shared Fable 5.2 guide, where the matching topic is called subagent delegation.